"Voice and Intelligence: Building the Human Interface for Customer Experience" is an Anthropic and Vapi webinar whose topics include how two components combine: real-time voice infrastructure and frontier large language models (LLMs) like Claude. Its claude.com page calls the result a "genuinely human interface". The on-demand session also looks ahead, covering where voice AI goes next and how viewers can position their team for it.